To stop callers from enumerating federation rules, Anthropic gives one answer to three cases in Workload Identity Federation: a nonexistent rule, an archived rule, and a rule the JWT is not authorized for all yield `401 authentication_error`. A badly formed rule ID or an absent required field is treated differently and yields `400 invalid_request_error`. If a 401 has no counterpart in the Claude Console's authentication history, the usual cause is an unrecognized `federation_rule_id`. Look up the `fdrl_` value in the Console and verify that the rule has not been archived.